# Briefing: From Research to Quadrants in a `/one-pager` Profile

**Subject.** How the `/one-pager` command of Anthropic's Investment Banking plugin (repository anthropics/financial-services) turns company research into a strip profile, a one-page slide summarizing a company.

**What Claude researches.** The command lists six areas: the company overview (HQ, founded, employees, leadership); the business description and positioning; key financials, namely revenue, EBITDA, margins and growth; valuation metrics, namely market cap, EV (enterprise value) and multiples; recent developments and news; and top shareholders, which applies to public companies.

**How the slide is organized.** Four quadrants sit between a header, which carries the company name, ticker and logo, and a source line at the bottom.

- Company Overview bullets go top-left and present HQ, founding, employees, CEO, CFO, market cap and industry.
- Business & Positioning bullets go top-right and present the core business, key products/services, competitive positioning and growth drivers.
- The Key Financials table goes bottom-left. The layout template shows revenue, EBITDA, margin and EV/EBITDA over two fiscal years, one of them an estimate.
- The bottom-right space takes either recent news or a stock chart with shareholders. In the template, that means a one-year chart and top shareholders listed with percentages.

**Conditions for delivery.** The command's quality checklist requires real data in all four quadrants, no leftover placeholder text, brand colors applied, accent bars on all section headers, a properly formatted financial table, sources cited at the bottom, and no text overflow or cutoff. It also calls for investment banking quality at the "GS/MS/JPM standard".